**Correcting Claude Tag in the same thread**

An in-thread correction is the way to handle a wrong answer from Claude Tag, the Claude app for Slack. Reply in the same thread where the answer appeared, say that it's wrong, and give the correct answer along with it. Correcting Claude there is also how you steer its next attempt. For example, if Claude Tag reported the wrong total, reply in that thread saying so and state the right total.